Spoken words treated as typed text

A prompt that begins as speech in the Claude mobile apps ends up as text. The spoken words go through a conversion to written form, and Claude is prompted with the result as though it had been entered by typing. This path from speech, to text, to prompt is what the dictation feature provides.